A biotech investment analyst has gathered a pile of documents about a drug: journal papers, a regulatory review and several web pages of unknown origin. He asks whether it matters which ones he hands to an automated trial forecast.

It does. The README for the clinical-trial-forecast skill, which Anthropic publishes in the anthropics/life-sciences repository, warns: "Text in your files can steer the agents." The agents are the sub-agents that read the files in his run folder's `uploads/` directory while they research the trial and build the model. The README gives two precautions, which are to use sources he trusts and to check claims against their sources. In practice, the analyst copies only trusted documents into `uploads/docs/`. After the run, he compares the report's claims with its numbered sources before relying on the probability of success.